**Adding agents, skills and environment settings to a Python Agent SDK query**

Extending a Python Agent SDK query means filling `agents` with a dict that maps strings to `AgentDefinition` objects, listing `plugins`, or giving `skills` either a list of strings or `"all"`. The surrounding environment is described by `cwd`, `cli_path`, `settings`, `add_dirs`, `env`, `extra_args` and `setting_sources`. The switches `include_partial_messages`, `include_hook_events`, `forward_subagent_text` and `verbatim_prompts` stay `False` until turned on. Every one of these names is a field of `ClaudeAgentOptions`.

```python
options = ClaudeAgentOptions(
    cwd="./project",
    skills="all",
    include_partial_messages=True,
)
```